`GET /v1/compliance/activities` is the Activity Feed endpoint of the Claude Compliance API. It accepts either `read:compliance_activities` or `read:org_audit` and returns a 403 `permission_error` to a key with neither. Two causes are common: a Compliance Access Key created without `read:compliance_activities`, and a Console Admin API key created while the Compliance API was not enabled for the organization. Fix it with a new key that includes the scope, or with a Console Admin API key that carries it.

```text
Missing required scopes. Got: ['read:compliance_user_data'] Needed one of: ['read:compliance_activities', 'read:org_audit']
```